# Case Comparison: Two Ways an Assembled Agent Can Fall Short

In the breakouts of the anthropics/agent-sdk-workshop repository (`02-breakouts/`), attendees learn the Python Claude Agent SDK (claude-agent-sdk-python) by assembling agents from pre-built libraries of tools and sub-agents. The exercises teach composition and prompt engineering for a use case that the attendee selects. Two of their scenarios test prompts from different directions.

**Stopping too early: account A-2201.** This case belongs to the account-intelligence breakout. The account's usage metrics look healthy, which invites a quick verdict. The decisive fact lies elsewhere: the executive sponsor just left, and the churn-signals knowledge base flags that departure. With a lazy prompt the conclusion is "easy renewal," and with a thorough prompt it becomes "find a new champion first."

**Failing to decide: the checkout incident.** This case belongs to the sre-agent breakout. The trail runs from a deploy at 11:42 to an error spike at 12:03, and runbook RB-001 covers it. The path is solvable, and the open question is whether the prompt leads the agent to commit to that path or to hedge.

| | A-2201 | Checkout incident |
|---|---|---|
| Breakout | account-intelligence | sre-agent |
| Key reference | Churn-signals knowledge base | Runbook RB-001 |
| Weak result | "Easy renewal" | Hedging |
| Strong result | "Find a new champion first" | Committing to the solvable path |

A prompt for A-2201 must push the agent beyond reassuring metrics, whereas a prompt for the checkout incident must push it to a conclusion.